**How to add public API to the Anthropic SDK for Java without an Important finding**

Reviewers of anthropics/anthropic-sdk-java follow the repository's REVIEW.md, which lists findings to report as Important alongside functional bugs. These steps turn several of those findings into tasks for a contributor.

1. **List what is new.** Put every new public name, parameter and option in the pull request (PR) description. An unlisted one is Important.

2. **Follow `CLAUDE.md`.** A violation of that file is Important, and the reviewer quotes the rule.

3. **Check the case of each word in hand-written public names, parameters and options.** In PascalCase and camelCase, write an initialism (an abbreviation made of initial letters) like a word: `ApiKey`, `AwsClient`, `UserId`. A product name that isn't an initialism keeps its capitals, as in `GitLab`. Wrong case is excused only when the name overrides or implements an existing one, or is the same option on another client.

4. **Give schema-deriving functions the required parameter.** A public function that derives a JSON schema from a `Class` needs a `JsonSchemaLocalValidation` parameter. Place it last and default it to `JsonSchemaLocalValidation.YES`. A missing parameter, another position or another default is Important.

5. **Confine behavior changes to the feature.** A change that still applies with the PR's feature switched off is Important.

6. **Test each behavior change.** It needs a test that fails before the change and passes after it.

7. **Fix every copy.** Where logic exists more than once, a fix made to one copy is reported.